**Q: Our best fundraising story is about one of the families we serve. I'm curious how Claude treats a personal story like that when writing an appeal. Does it just start drafting?**

It doesn't in the example from Claude Academy's nonprofit tutorial "Plan a year-end campaign with Claude." The appeal there features a parent's story. Claude, working in Claude Cowork, first checks that the parent agreed to share it. Only after that check does it draft the appeal, the fundraising message for the year-end campaign. The draft is written in the organization's own voice. The order in the example is the consent check first and the writing second.